At an auto insurer, Dana's script asks Claude one question about many claims. She builds each system prompt by pasting the claim's intake packet on top of the underwriting manual, and every request is billed for a new cache write.

The order is the problem. Prompt caching on the Claude API reuses a matching prefix, and with the variable packet first, the bytes diverge from the start of the system block. To share the cache across requests, put the stable content first, set the breakpoint (the `cache_control` marker) after it, and leave the variable content as an uncached suffix. In Anthropic's Python SDK:

```python
system=[
    {"type": "text", "text": MANUAL, "cache_control": {"type": "ephemeral"}},
    {"type": "text", "text": intake_packet(cid)},
]
```

`MANUAL` is the fixed manual and `intake_packet(cid)` returns one claim's context. The manual is written once, and following claims read it while the cache lasts.